**I remember having to pass `type:` to nearly every `::with()` call in the Anthropic PHP SDK. A colleague's Managed Agents code leaves it out. Isn't that a bug?**

It depends on the SDK version, and your memory matches the older releases. Before 1.0.0, the Anthropic PHP SDK required a `type:` argument on most `::with()` calls, the static methods that build typed parameter objects. Claude Managed Agents code that omits the argument needs version 1.0.0 or later. On such a version, this is valid:

```php
use Anthropic\Beta\Agents\BetaManagedAgentsWebFetchToolConfigParams;

BetaManagedAgentsWebFetchToolConfigParams::with(enabled: false);
```

Look at which version of `anthropic-ai/sdk` the project has installed. At 1.0.0 or above, your colleague's code is fine. On anything earlier, either upgrade or supply `type:` where those versions require it.